Creating, reading, updating and deleting support tickets from Claude takes five MCP tools, one each for creation, update and deletion and two for retrieval:

```
createTicket
updateTicket
getTickets
getTicket
deleteTicket
```

All five belong to the Zoho Desk plugin, which is listed in the Claude marketplace for automating Zoho Desk customer support workflows.